**What does a detailed prompt for a fillable conference registration PDF look like in Claude?**

Claude Academy's example prompt lists each section, marks fields as required or optional, and names the input type for the choices. An excerpt:

```
Create an interactive PDF registration form with these sections:
- Attendee Information: Full name, email (required fields), company/organization and job title (optional)
- Registration Details: Dropdown for ticket type: Full Conference Pass ($899), Single Day Pass ($349), Virtual Access ($199), Student Pass ($99); Dietary preferences with checkboxes: Vegetarian, Vegan, Gluten-Free, Other; Text field for additional dietary requirements
```

Further sections cover session interests and communication preferences, both with checkboxes. The prompt ends by asking for a professional color scheme, a branded header with the event's name, venue and dates, and contact info.